**I assumed Claude Enterprise had no spend caps until the July 2026 update. Is that correct?**

No, spend caps came earlier. When Anthropic announced new analytics and cost controls for Claude Enterprise on July 2, 2026, it described them as building on controls it already provided. Those existing controls were spend caps at every level, access and model routing, a usage analytics dashboard with exports and an Analytics API, and effort controls. Anthropic called the richer analytics and more granular cost controls "the newest additions to a control surface we've been building on for months." The items introduced on that date were richer admin analytics, model-level entitlements and spend alerts.